Having inherited a small web app whose login crashes, Lena must decide which pieces of the project to put in front of her coding assistant.

Anthropic's guide "Scaling agentic coding across your organization" pastes four items from its sample app into its content-rich debugging prompt example for Claude Code. The first is the login controller, `controllers/userController.js`, with the failing line marked in a comment:

```js
// Generate JWT token - LINE 45 WHERE ERROR OCCURS
const token = jwt.sign(
  { userId: user.id, email: user.email },
  process.env.JWT_SECRET,
  { expiresIn: '24h' }
);
```

The others are the database configuration in `config/database.js`, the current `.env` file, and the `CREATE TABLE users` schema. Together they show the code that fails, how it connects to the database, the settings it reads, and the table it queries. Lena can gather the matching files from her own app.